**Is there an example of an action with an optional setting? I want a default when nobody supplies a value.**

Yes: `archive-old-newsletters.ts`, a TypeScript action template with the id `archive_old_newsletters` in the email-agent demo (claude-agent-sdk-demos repository, v2 Actions specification). An action template defines a reusable one-click operation, and this one archives newsletters from TechCrunch, Morning Brew and Hacker News. Its single parameter, `daysOld`, is an optional number that defaults to 30:

```typescript
parameterSchema: {
  type: "object",
  properties: {
    daysOld: {
      type: "number",
      description: "Archive newsletters older than this many days",
      default: 30
    }
  },
  required: []
}
```

The empty `required` array leaves it optional. The default appears a second time in the handler, which applies it while destructuring:

```typescript
const { daysOld = 30 } = params;
```